An `ArgumentError` stops a Ruby museum-ticketing chatbot in its test suite. One fixture hands a whole hash to the message constructor, and another leaves out who is speaking.

Ruby SDK v2 (Claude API version `2026-10-21`) keeps `Anthropic::MessageParam.new`, which now returns an instance of the class for the given role. It accepts keywords only, so a hash has to be splatted with `**`. It raises `ArgumentError` if `role:` is absent or isn't one of the three roles: user, assistant, and system.

```ruby
# Still works
Anthropic::MessageParam.new(role: :user, content: "Hello, Claude")

# From a hash
Anthropic::MessageParam.new(**hash)

# The role's class, with no role:
Anthropic::UserMessageParam.new(content: "Hello, Claude")
```

When the speaker is known in advance, the last form suits the second fixture, since `Anthropic::UserMessageParam` is built without a `role:` keyword.